`Cannot switch renderers in this session` means that `/tui`, Claude Code's renderer-switching command, ran in a session with restrictions that Claude Code can't pass to the restarted process. Nothing is changed. The text in parentheses names the restrictions that were found, as in this example:

```text
Cannot switch renderers in this session — it has restrictions a restart can't carry over (permission rules set for this session only). Nothing was changed. Running /tui fullscreen in a session started without them switches every later session too.
```